Self-hosted Claude Managed Agents used with Microsoft Foundry get no separate rule under legacy zero data retention (Legacy ZDR). The model calls that your server makes are covered just as other Foundry calls to Claude are. One condition applies: Legacy ZDR must be enabled for the Azure subscription that holds your Foundry resource.